**Limiting tool calls with a sentence in the prompt**

A cap on tool use can be written into the prompt as ordinary text. The Claude Cookbook's Observability Agent notebook, published September 12, 2025 and built on the Python package `claude_agent_sdk`, ended a question about flaky tests in facebook/react's recent failures with the words "You can only make one tool call." In that recorded run the agent made exactly one call. The call went to the GitHub server connected through the Model Context Protocol (MCP), and the tool chosen was `mcp__github__search_issues`.